The shortest platform list for classifier refusals has five entries and includes no Claude Fable model, no Claude Mythos model and no Claude Opus 5.6. Classifier refusals are Messages API responses to requests that a safety check declined. On this platform they are available for two Opus models (Claude Opus 5.5 and Claude Opus 5), two Sonnet models (Claude Sonnet 5.6 and Claude Sonnet 5.5) and Claude Haiku 5.5. Microsoft Foundry (hosted on Anthropic) does list the missing models, and the five-model list belongs to Microsoft Foundry (hosted on Azure).